**What does the top and bottom of the company research report look like in Anthropic's initiating-coverage skill?**

The initiating-coverage skill belongs to the equity-research plugin in Anthropic's financial-services GitHub repository. Its Task 1, called Company Research, comes with a fixed output template. The report opens with a title line, a date, an analyst name if one applies, and a table of contents:

```
COMPANY RESEARCH REPORT: [Company Name]
Date: [Date]
Analyst: [Your name if applicable]

TABLE OF CONTENTS
```

After the nine body sections, the template closes with a bibliography block:

```
DATA SOURCES
[List all sources with dates and URLs]
```

The analyst line is optional. The closing list has to cover every source used, and the sources are given with their dates and URLs.